Sofia curates a Claude Code plugin marketplace for a game studio. She knows that `deploy-kit` needs `audit-logger`, and she would like to record that in the catalog file she maintains rather than in the plugin's own manifest.

Claude Code accepts dependencies, the other plugins that a plugin relies on, in the plugin's marketplace entry as well as in its `plugin.json`. Sofia adds a `dependencies` array to the entry inside the `plugins` array of `.claude-plugin/marketplace.json`:

```json
{
  "name": "deploy-kit",
  "source": "./deploy-kit",
  "dependencies": [
    { "name": "audit-logger", "marketplace": "your-shared-marketplace" }
  ]
}
```

Because this dependency sits in another marketplace, she also adds `your-shared-marketplace` to `allowCrossMarketplaceDependenciesOn` in the same file. Without that, `claude plugin install` refuses the install unless the user already has `audit-logger` installed and enabled at the same scope.